The last two lessons in Claude Academy's course on deploying Claude Enterprise are "How the decisions connect" and "When a new product arrives". A learner reaches them after the parts on Structure & Identity, Access, Governance, Spend and Visibility. In the outline of "Deploying Claude Enterprise with confidence", both lessons belong to the closing part, titled "Your rollout".